Most of each request from a greenhouse automation agent is taken up by descriptions of the vents, pumps and sensors that Claude can operate. The system prompt is only two lines. The developer has seen reuse switched on only for system text, so he considers copying the descriptions into it.

That move isn't needed. In the Claude C# SDK, prompt caching is controlled through a `CacheControl` property that appears in more places than a system prompt's `TextBlockParam`. Tool definitions have it as `Tool.CacheControl`, and the request has it at the top level as `MessageCreateParams.CacheControl`. The request-level form looks like this:

```csharp
new MessageCreateParams {
    Model = "claude-opus-5-6",
    MaxTokens = 4096,
    CacheControl = new CacheControlEphemeral(),
    Messages = [new UserMessageParam { Content = "Is bay 3 too humid?" }],
}
```

Afterwards, `response.Usage.CacheReadInputTokens` and `response.Usage.CacheCreationInputTokens` show whether caching took effect.